**Troubleshooting mid-conversation system messages in the Claude API**

A mid-conversation system message is a `{"role": "system", "content": "..."}` entry placed in `messages[]` to pass the model an operator instruction during a conversation. The entries below pair a symptom or a check with its fix.

**Claude Opus 5.6 does not act on an instruction sent after tool results.** This model might disregard a system message in that position when the message does not say where it came from. Begin the application's own text with an attribution line, for example "This app received the following while you were working."

**Claude Sonnet 5.6 gives a wrong number.** Look at the message before the system entry. When it is a question asking only for a calculation's result ("Number only"), a system message right after it can lead Claude Sonnet 5.6 to skip thinking and miscalculate. Move the instruction into the user message, ahead of the question.

**The model is Claude Sonnet 5.** That model lacks the feature, so the instruction belongs in the top-level `system` parameter.

**The message may be in the wrong position.** Check both neighbors. Before it must come a `user` message, or an `assistant` message whose end is server-tool use. After it must come an `assistant` turn or nothing at all. A system message followed directly by a `user` message breaks the second rule.

**The message opens the conversation or holds non-text content.** Neither is permitted. Index `messages[0]` is closed to system messages, and the initial prompt goes in top-level `system`. Content is limited to text.